**Whose Google account should Claude Tag sign in with?**

A school's technology coordinator is setting up Claude for the teachers' channel. The Google login screen offers his own account, which already sees the curriculum folder, and using it would save a step.

He should sign in with a dedicated Google account instead, such as `claude@yourcompany.example.com`. A Claude Tag Google connector added with Google sign-in is shared. Anyone in a channel where it is on can ask Claude to read whatever the signed-in account can see in Drive, Calendar and Gmail. With his own account, that would be everything it can see, not only the curriculum folder.

A dedicated account begins with no access at all. It gains only the folders and calendars that he shares with it, and its activity appears under a separate identity in Google's audit log.